A retired teacher learns that her advisor uses AI to prepare portfolio reviews. At their next meeting she asks him directly whether a machine is now deciding what happens to her savings.

He uses Claude for Financial Advisors, Anthropic's plugin for advisory practices, and Anthropic's page for it answers her question: "Claude does not give investment advice." What Claude does is pull the information together and draft the analysis for the advisor's review. In Anthropic's words, "The advice and the decision stay with you," where "you" is the advisor.

So he can describe the division of labor to her exactly. Claude gathers information from the systems he has connected and produces a draft analysis. He reviews that draft, and the advice she hears and the decision behind it are his.